A wedding seating-chart planner has a Python launcher that treats everything arriving from the queue as a customer conversation and starts a container for it.

That assumption is unsafe. With Claude Managed Agents (beta) on a self-hosted environment, the mid-level work poller yields work items, and not all of them are sessions. Code that dispatches containers itself should skip any item whose `work.data.type` is not `"session"`:

```python
async for work in client.beta.environments.work.poller(
    environment_id=environment_id,
    environment_key=environment_key,
    auto_stop=False,  # the container owns the stop call
):
    if work.data.type != "session":
        continue
    await launch(work)  # the planner's own container launcher
```

The check is only needed in custom dispatch code. A loop that passes every claimed item straight to the SDK worker's `handle_item()` can omit it, because that method ignores and force-stops non-session work items itself.